Two market analysts compare notes and are puzzled. They ran the same saved research workflow on the same topic, but one received a written report and the other got tables of numbers. One was in Cowork and the other in Claude for Excel.

The workflow is a skill, and Claude adapts a skill to the surface, meaning the app, that it is running in. A research skill may yield a Word document in Cowork and detailed data breakdowns in Excel. Some skills may also simply work better on one surface than on another, so an analyst can choose where to run it based on the output needed. If the analyst lets Claude work across apps, Claude can orchestrate another app to apply the skill.